**Q: Is there anything in the Claude marketplace that will look at my actual web page and tell me how to get it ready for AI agents? I'm tired of generic checklists.**

WebMCP Evaluator is a plugin in the Claude marketplace built for that job. It reviews one public HTTPS page and returns an actionable, detailed review and build plan for making that page ready for AI agents. Its listing says the plan is "based on your content, not generalized advice," meaning it draws on what the reviewed page itself contains. Two conditions define the scope: a review covers a single page, and that page is a public one served over HTTPS.